**Installing the HR Plugin**

Anthropic's HR Plugin, a people operations plugin for Cowork and Claude Code, is installed with two commands run in order. The first adds the `anthropics/knowledge-work-plugins` repository as a plugin marketplace. The second installs the plugin from that marketplace under its identifier, `human-resources`.

```bash
claude plugin marketplace add anthropics/knowledge-work-plugins
claude plugin install human-resources@knowledge-work-plugins
```